Every shift, a restaurant group's kitchen-planning assistant loads a long cached system prompt of menus and supplier lists. It runs on Claude Sonnet 5.6 through Microsoft Foundry (hosted on Azure). When a request is refused, the developer's code resends it to a second model, and the bill shows the same prompt being cached again, because each model has its own prompt cache.

Fallback credit fits this case. On Microsoft Foundry (hosted on Azure) it is in beta on the Messages API for Claude Opus 5.5, Claude Opus 5, Claude Sonnet 5.6 and Claude Sonnet 5.5. The developer sends the `fallback-credit-2026-07-01` beta header on both the first request and the retry, and puts the refusal's `fallback_credit_token` on the retry. The part that the first model read from its cache is then billed at the read price. The retry must repeat the prompt, tools and thinking blocks exactly.